**Claude Security for Claude Code: what the plugin is and how a full scan works**

Claude Security is a plugin listed in the Claude plugin marketplace. It provides vulnerability scanning and patch generation, using researcher agents to look for problems and adversarial validation to check the results. The plugin takes the vulnerability detection and patching capabilities behind Claude Security and packages them for Claude Code. It is in beta.

A scan runs inside the user's session, on the user's own machine. The target can be any repository the user is able to clone, and the scan draws on the Claude access the user already has.

The broadest option is Scan Codebase, which covers the whole repository, including code the user didn't write. It does four things:

1. It maps the architecture of the repository.
2. It threat-models every component.
3. It fans research agents across the code.
4. It verifies what those agents find.

Every finding that Scan Codebase returns has five parts. A severity rates how serious the problem is. A CWE category places it in the Common Weakness Enumeration, a classification of software weaknesses. The finding also describes the potential impact, gives steps to reproduce the problem, and suggests a path to remediation.